`block_binding` is the Claude API field that a request needs for `drop_block`, the mode that drops thinking blocks failing the prefix check on an edited history. On Claude Haiku 5.5 it works only with adaptive thinking:

```json
{"thinking": {"type": "adaptive"}}
```

Claude Haiku 5.5 also accepts `thinking: {"type": "disabled"}` at effort `high` or below, but sending `block_binding` together with that setting is a 400. As a result, `drop_block` is unavailable while thinking is disabled.